**Q: Some people can sign in to our product with Claude and others get rejected. Is there one setting that decides who's allowed?**

Check **Who can link** on the OAuth app's **Settings** tab in the Claude Console. For signing in with Claude, which is in beta, it explains two failures.

If it reads **Test users only**, add the blocked tester's email address to the **Test users** list.

If it's limited to your organization, people outside your Console organization see "Can't sign in to" your app on Claude's approval page until you open the app to other people. Be careful there: if Anthropic hasn't approved the app, members who aren't test users lose sign-in when you open it. You can keep up to 10 by adding them as test users in the same save.